**Q: Which time-clock punch problems does payroll-prep (Anthropic's Small Business plugin) look for?**

Its anomaly rules list four kinds of missing or broken punches, and each is raised to the owner as a flag rather than repaired.

- **Clock-in with no clock-out:** the hours for that shift are unknown, and this check always fires.
- **Clock-out with no clock-in:** it receives the same treatment.
- **Zero-length shift:** the person punched in and out within a few minutes. This is usually a double-tap, but the owner is still asked.
- **Overlapping shifts for one person:** two entries cover the same clock time, and they are never merged.

A sample flag reads: "Marcus, Thursday 3/12: clocked in 6:40 AM, never clocked out. Hours unknown. What did he work?"